**A pairing session on a `403` that gives no reason**

Two engineers are debugging linked billing (Claude Platform OAuth, beta), where a connection lets their app bill a customer's Claude organization through a user profile.

**Mara:** It's 403 `user_profile_billing_not_authorized`, with no explanation. Shall I ask the customer to link again?

**Dev:** Not yet. The code means that no connection lets this request bill the profile it names, and relinking won't fix a wrong request. Is it the profile they linked? Are we authenticating as the operator service account of the app they linked through, or with that connection's access token? Another app's service account is refused if they haven't linked through that app.

**Mara:** The profile is right, and we send their access token.

**Dev:** Then read the connection status for this app. `not_connected` means no link here, even if they linked through our test app. `disconnected` means it ended: the profile shows as **Unlinked**, and `last_revoked_reason.type` says why. Either way we could bill only ourselves, with `bill_to: "self"`, until they link through this app.

**Mara:** It reads `connected`.

**Dev:** How old is the connection? A new one usually works at once but can take about 10 seconds after the code exchange. If it were that new, we'd wait until then and send once more.

**Mara:** They relinked yesterday. Our stored token is older than that.

**Dev:** That explains it. A token works only for the connection that issued it; afterward it can get this error or 401 `authentication_error`. Switch to the new connection's token. Had neither cause fit, we'd send a refused request's ID to Anthropic support or our account team.